**New to Managed Agents on Bedrock here. My send-events response has an "interrupt" event in it. What does that one stand for?**

That element is a `BetaManagedAgentsBedrockUserInterruptEvent`. In the beta Managed Agents API on Amazon Bedrock, it is the interrupt event that pauses the agent's execution and hands control back to the user. You see it in the `data` array of the Send Events response (`POST /anthropic/v1/sessions/{session_id}/events`) because that array lists the events successfully sent to the session, and your request included an interrupt. One related detail about the request side: a call holding only `user.interrupt` events is the exception to the rule that sending events tries to start the session's sandbox when none is running.